**How to verify the operator service account before the first customer links**

An app that uses linked billing (Claude Platform OAuth, beta) bills Claude API requests to customers' Claude organizations. Its operator service account, the service account chosen for the app in the Claude Console, matters both when linking and when billing.

1. **Confirm that the app has one.** Without it, the code exchange returns `unauthorized_client` with the `error_description` `the client is not registered for this grant`.
2. **Confirm the default workspace.** The app needs one that isn't archived.
3. **Confirm membership.** The operator service account must be a member of that workspace. Choose one it belongs to, such as the built-in workspace named **Default**. For steps 2 and 3, `error_description` names the workspace problem.
4. **Recover a refused exchange.** `unauthorized_client` doesn't consume the authorization code, which is good for 5 minutes. Save the fix and exchange the same code. Saved changes can take a few minutes to reach `auth.claude.com`, so wait and retry if refused again. After the code expires, send the customer to approve again.
5. **Bill with a matching credential.** A request must name the user profile that the customer linked, and authenticate either as the operator service account of the app they linked through or with that connection's access token. Another app's service account gets 403 `user_profile_billing_not_authorized` if the customer hasn't linked through that app. The response gives no reason. Correct the request, since a new connection won't help.
6. **Use the account when you pay.** To serve a refused customer at your own cost, resend with `bill_to: "self"` in `billing_policy`, as the operator service account and not with a customer's access token. Requests that send `billing_policy` need the beta header `user-profiles-billing-2026-10-01`. An organization that Anthropic has limited to billing customers can't pay for requests itself.